One job in a game studio's self-hosted sandbox ran far longer than the others, and the build engineer can't tell whether a shell command or a call to Claude's API was slow. His TypeScript logs show only the start and the finish.

The `anthropic.environment.work` OpenTelemetry span breaks the job down. The Anthropic SDK's environment worker, a helper that claims work items in a self-hosted sandbox, emits one such span per work item. Two kinds of children sit under it: the spans for the requests that the environment worker sends while it handles the item, and a tool span for each tool that it runs for the item.

Tool spans are named with a fixed name, a space, and the tool name, as in `anthropic.tool_use bash`. The engineer expands the slow work span and compares its children's durations. The CLI and the Python, TypeScript, and Go SDKs emit the work span.